Priya, a backend developer, has spent the afternoon refactoring a payments service with Claude Code and suspects the conversation has become too big for the model to hold. The `/context` command answers that question. It breaks down what is using the context window, and when the conversation has grown past the model's window, it puts a warning at the top of its output:

```text
Context exceeds the 200k-token limit by 94k tokens — run /compact or /clear to continue.
```

The line tells her the limit, how far over it she is, and which commands free up space. `/compact` summarizes earlier turns, while `/clear` starts fresh. Her colleague on an older install sees something less helpful: before v2.1.216, `/context` simply reported usage above 100%, with no warning line to explain the figure or how to recover.